`LanguageModelError` covers only some Claude API errors in Claude for Foundation Models (Swift, beta, OS 27 betas). Three cases are mapped. `.rateLimited` stands for HTTP 429 (rate limit) and HTTP 529 (overloaded). `.timeout` stands for a request that runs past the configured timeout. `.contextSizeExceeded` stands for HTTP 413 (over the size limit) or an invalid request whose error message contains the word `context`. The usual error for a prompt that's too long is not among them; it arrives as a type that the package doesn't make public.